**Default effort as the starting point on a new model**

Default effort is not the same for all Claude models, and the token allocation behind a given level can change from one model to another. After a migration on the Claude API, the previous `output_config.effort` value should therefore not be carried over. Run a fresh sweep of effort levels, and begin it from the new model's own default.